**Q: Who can see or check what my custom Claude widget does on Android? And do its links open without warning?**

Claude can run safety checks on what the widget sends out, including between your taps. These checks count toward your usage limits.

For links, the Claude app usually shows the address and asks before opening it. A link to a site you allowed can open right away.

Your home screen app has access too. Because it's the app that displays the widget, it can read what the widget shows and press the widget's buttons. All of this applies to custom home screen widgets in Claude for Android, which are in beta on the Pro, Max, and Ultra plans.